**The review-pr command in Claude Code Action**

Claude Code Action, kept in the GitHub repository anthropics/claude-code-action, is a general-purpose Claude Code action for GitHub pull requests and issues that can answer questions and implement code changes. Among the repository's files is `.claude/commands/review-pr.md`, a Markdown file that defines a command for reviewing a pull request (PR).

The file opens with frontmatter, the block of settings between two `---` lines at the top:

```
---
allowed-tools: Bash(gh pr comment:*),Bash(gh pr diff:*),Bash(gh pr view:*)
description: Review a pull request
---
```

Two settings appear in that block. The `description` field gives the command's purpose in four words, "Review a pull request". The `allowed-tools` field lists three commands of the GitHub CLI, the `gh` command-line tool, each written as a `Bash(...)` entry: `gh pr comment`, `gh pr diff` and `gh pr view`.

Below the frontmatter come the instructions to Claude. The first of them reads: "Perform a comprehensive code review using subagents for key areas". A subagent here is a reviewer to which Claude hands one area of the work, and the file names five of them:

- code-quality-reviewer
- performance-reviewer
- test-coverage-reviewer
- documentation-accuracy-reviewer
- security-code-reviewer

The names mark out the areas that the review covers: the quality of the code, its performance, its test coverage, the accuracy of its documentation and its security. Four of the five follow the pattern of an area plus "reviewer", while the last adds a word and is spelled security-code-reviewer.